**Is going from 0.22 to 1.0 of the TypeScript Vertex SDK just a version-number cleanup?**

I assumed Anthropic had simply decided to call the Vertex client stable, so I was going to bump it without review.

**Answer:** Review it first, because 1.0.0 carried a breaking change. Version 1.0.0 of the Anthropic TypeScript Vertex SDK, the package for using Claude through Google Vertex, was released on 2026-10-21 and added support for the new API version 2026-10-21. That addition was listed both as a feature and as a breaking change. The API version is named by a date, and it matches the day of the release. The release just before it was 0.22.0, dated 2026-10-20.